**Verifying that the token file was written on a new MCP tunnel host**

A current timestamp and a nonzero size in the `ls -l` output are the signs that the token was saved on a Docker Compose host joining a Claude Enterprise MCP tunnel. These commands, run in the deployment directory, prompt for the value and install it with mode `0400` for user and group `65532`:

```bash
(
  sudo -v && printf 'Connect token: ' && read -rs TOKEN; echo
  [ -n "$TOKEN" ] && printf %s "$TOKEN" |
    sudo install -m 0400 -o 65532 -g 65532 /dev/stdin data/connect-token &&
    sudo ls -l data/connect-token
)
```

The value to enter comes from an Owner or Primary Owner: a connect token named for this host, kept in `data/connect-token`.